**When a workflow invents its own agents, doesn't it pick a model and toolset for each one too?**

No, the workflow supplies only the system prompt. In Claude Managed Agents (beta), a dynamic workflow is written by the session's agent and can define new agents for a run. Each agent defined this way runs on the session agent's model. It also receives the session agent's `tools`, `mcp_servers` and skills, and those tools keep their permission policies.

Receiving all of them is today's behavior, and the API doesn't promise it, so avoid designs that depend on every tool being passed along. When a step needs a different model or its own tools, create that agent and list it in `workflows.predefined_agents`, because a listed agent runs with its own configuration.